`IMeetingService` in the Zoom Windows Meeting SDK exposes a getter for each core meeting feature, according to the Zoom plugin's architecture guide in Anthropic's knowledge-work-plugins repository. `GetMeetingAudioController()` covers audio mute and unmute, and `GetMeetingVideoController()` covers video start and stop. `GetMeetingShareController()` handles screen sharing, while `GetMeetingChatController()` handles meeting chat. Participant management comes from `GetMeetingParticipantsController()`, recording and raw data from `GetMeetingRecordingController()`, and waiting room management from `GetMeetingWaitingRoomController()`.